**We deleted a repo and later another team created one with the identical name. Surely our Claude Tag Bundle update will reject the old entry?**

It won't, if you're allowed to add the new repository. When a repository in the Bundle was deleted or transferred and another repository took its name, Update Bundle Repositories accepts that name. The same holds for an `owner/*` entry when another connected GitHub organization has taken the name.

Acceptance has two effects: the name's new holder is granted access, and a renamed repository or GitHub organization that you left out is removed. Read the current lists with Get Bundle Repositories before resending a saved copy. The Claude Tag API is in beta and serves Claude Enterprise organizations only.